`runner.Params.MaxTokens = 2048` raises the output token limit for the next API request in the Go SDK's tool runner, a beta helper that automates tool calls on the Claude API. The assignment works because `Params` is a public field, and edits made between `NextMessage(ctx)` calls apply to the following request. It does not suppress the automatic append. Unlike the runners in other SDKs, the Go runner adds the assistant message and tool results unconditionally.

```go
message, err := runner.NextMessage(ctx)
if err != nil {
	log.Fatal(err)
}
if message != nil {
	runner.Params.MaxTokens = 2048
}
```